Running Managed Agents sessions in a self-hosted environment has a cost on Claude Platform on AWS: those sessions cannot attach memory stores. The refusal arrives at session create, so the session with the store attached never starts. A team on this Anthropic-operated service that wants the agent to use a memory store should create the session on a cloud environment, which attaches stores in the usual way.